**One of my projects uses two folders under `~/Claude/Projects`. Will both be in my export from Claude Desktop on 3P?**

No, only the first. Claude Desktop on third-party (3P) exports the files of each project's folder that sits directly inside the **Projects** folder of your Claude files folder, which is `~/Claude/Projects` by default. When you chose several folders there for one project, the export takes the first and skips the others.

The export also picks up files that you added under **Files**, plus the folders there that **Merge into existing** added. From Claude Desktop 20.24353.0 on, it covers project folders in a `Claude/Projects` folder that the app created inside an allowed folder. If your administrator set `allowedOrganizationUuids`, the export is limited to sessions, their files, and project names and instructions.